A customer who keeps their own bucket has their Claude API traffic sent through a workspace specific to them, called the customer's linked workspace. That differs from a customer whose bucket is in the platform's hands, whose traffic belongs in the workspace that has Enterprise Frontier Safeguards (EFS) turned on. A platform offering EFS therefore checks bucket ownership when choosing between these two destinations.